Under `NobodyHardDeletesSlabVersions`, a statement in the bucket policy of an Enterprise Frontier Safeguards (EFS, in beta) customer-owned Amazon S3 bucket, `s3:DeleteObjectVersion` is denied for the `slab/` prefix. The denial reaches every person and every role, and Anthropic's roles are not exempt. As a result, only the bucket's lifecycle rules can permanently delete an object version under `slab/`. That holds for as long as versioning is on and the statement remains in the policy.